**No reason given: reading a 404 in a threaded agent loop**

Two unrelated problems produce status 404 for an agent that uses message threads, the Claude API beta that holds a conversation server-side between turns. One is a `model` value that names a model that does not exist. The other is a thread that the API can't carry forward. Replaying the full conversation is the remedy for the second case, so the agent has to look past the status before acting. The deciding field is `error.details.error_code`. When it holds `thread_not_found`, the thread can't be continued, although nothing in the response identifies why.